Not every API provider supports server-side fallbacks, and for those that lack them the Anthropic Go SDK shipped a middleware that performs fallbacks on the client. It arrived on 2026-06-09 in `anthropic-sdk-go` 1.49.0, the release that also brought server-side fallbacks on refusal and the model IDs `claude-fable-5` and `claude-mythos-5`. A server-side fallbacks default option and a wider range of client-side fallback credit token types followed on 2026-07-24 in 1.61.0.